**Changing some of a project's tags while keeping the rest**

A caller of the Claude beta API who wants to set or remove a few tags on a project does not have to resend the others. The changes are merged into the project's existing tags, and keys left unnamed in the request hold on to their values. The operation is `POST /v1/organizations/apps/projects/{claude_project_id}/tags`, called Update Project Tags. Its read counterpart, Get Project Tags, is a `GET` on that path and returns the project's tags.